"How healthcare organizations use Claude Tag" is an Anthropic article dated September 14, 2026, written by Camy Pearson, Maria Howe and Araba Koomson. It described how three companies, Insight Health, Tennr and Medallion, were building human-agent teams with Claude Tag (beta), the product that brings Claude into Slack as a teammate. The work it covered was triaging production alerts, maintaining internal tools, and answering questions about payer rules.